**Questions and answers about using Nooks with Claude**

**Can a seller ask Claude about information held in Nooks?**
Yes, according to the Nooks listing in the Claude marketplace. It says that users can ask about their deals, their calls and their pipeline from within Claude.

**Where does the information behind the answers come from?**
It comes from the user's own Nooks data. The listing's phrase for this is "grounded in your Nooks data," meaning that what Claude says about a deal, a call or the pipeline draws on what the user has in Nooks.

**What kind of product is Nooks?**
Its marketplace entry labels it a "Revenue Agent Platform." In full, the description calls Nooks "the Revenue Agent Platform where human sellers and AI agents work together to drive pipeline and win more deals." By that account, people and AI agents share the sales work on the platform.

**In what form is Nooks offered for Claude?**
The Claude marketplace lists it among its plugins.

**How does someone find it and add it?**
The plugin's page is claude.com/marketplace/plugins/nooks. From there, the link labeled "Add to Claude" is the way to add Nooks, and it opens in a new tab.